Keeping an agent's tool calls on hardware the user controls, confined by a policy the user writes, is possible while the agent loop itself stays on Anthropic's servers. One arrangement creates a separate sandbox on the user's machine for each session, restricts it to whatever `policy.yaml` permits, and applies those rules from outside the sandbox rather than within it. This is the design of the OpenShell quickstart for Claude Managed Agents, which uses NVIDIA OpenShell as the sandbox runtime and is published in anthropics/claude-quickstarts.